Two days before shipping a banking app update, a release engineer named Hana notices that some method names in the support chat code were copied from an older example. She is also planning a library upgrade for the next sprint. The Zoom plugin's Contact Center Android runbook, in Anthropic's knowledge-work-plugins repository, speaks to both worries. It warns that Zoom SDK and API names can drift by version.

Before release, the runbook says to validate current names against the docs or raw docs. The official docs it lists are https://developers.zoom.us/docs/contact-center/android/ and https://marketplacefront.zoom.us/sdk/contact/android/index.html, and the raw docs are at `raw-docs/developers.zoom.us/docs/contact-center/android/` and `raw-docs/marketplacefront.zoom.us/sdk/contact/android/`. Before the upgrade, Hana should re-check the release notes for renamed or deprecated methods.